# Worked example: planning a TypeScript SDK upgrade from 1.12.0 to 1.18.0

A developer maintains an internal tool on version 1.12.0 of the Anthropic TypeScript SDK. The tool lists and updates workspaces, reads beta user profiles and pulls the cost report. A new requirement asks it to list workspaces by user profile.

**Setting the target.** The `user_profile_ids` filter for listing workspaces was added in 1.18.0 (2026-12-07), so that is the minimum. The developer then checks the releases along the way.

**1.13.0 (2026-11-23).** External Storage entered the Admin API beta, with webhook events for external storage failure and recovery. The tool uses neither, so nothing changes.

**1.14.0 (2026-11-24).** This release added Google-managed data controls for Google Cloud projects and for user profiles, and support for compliance review cases, notices and items. The tool calls none of these.

**1.15.0 (2026-11-30).** Two additions touch the tool directly: `user_profile_cleared` on workspace updates and the error codes for cost report size limits. The third, `api_key_requester_unconfirmed`, went to the Admin API. The developer extends the error handler.

**1.18.0.** Here the beta user profiles resource changed shape. It stopped sending a beta value by default and took on the fields of the generally available resource plus `policy_attestations`, while keeping its enrollment URL method. New items were `programs`, `enforcement_status`, `enforcement_actions`, an enforcement status filter for listing, and the eligibility list methods (list, retrieve, download) with typed errors. Workspaces gained the `storage_capacity_reached` error code, and organization skills analytics gained `plugin_id`.

**Resulting tasks.** Use `user_profile_ids`, handle `user_profile_cleared` and `storage_capacity_reached`, cover the cost report size codes, and recheck each profile field that the tool reads against the 1.18.0 types.